**A mountain of reviews and an impatient shopper**

An online shoe retailer has two jobs for AI. Every night, a huge pile of customer reviews must be tagged by topic before the morning meeting. During the day, shoppers type sizing questions and expect an answer right away. Olu, the data engineer, notices that both jobs are really about getting responses back as fast as possible.

Claude Haiku is the model to choose when speed matters most. That covers real-time user interactions, like the sizing questions, and high-volume processing that needs the fastest possible responses, like the nightly tagging. Olu can point both workloads at Haiku.

Haiku is Claude's fastest model, optimized for speed and cost efficiency rather than maximum intelligence. If Olu later adds a complex task that requires strong reasoning, Claude Opus is the choice for that task, at the price of moderate latency and higher cost.